**Code review question: a teammate wrote `(new Base64ImageSource())->withData(...)`. Should I flag it as wrong?**

It isn't wrong, although it isn't the recommended form. The Anthropic PHP SDK offers two ways to initialize value objects, which are classes such as `Base64ImageSource`.

The recommended way is the static `with` constructor, called with named parameters: `Base64ImageSource::with(data: 'U3RhaW5sZXNzIHJvY2tz', ...)`, where the dots stand for the remaining parameters.

The SDK also provides builders as an alternative, and that is what your teammate used:

```php
(new Base64ImageSource())->withData('U3RhaW5sZXNzIHJvY2tz')
```

Since both forms are supported, a fair review comment would suggest the static `with` constructor as the recommended approach without treating the builder as a bug.